An onboarding specialist at a clinic-scheduling vendor returns from a week off. She needs to catch up on one client: what the agreed steps are, whether the intake questionnaire came back, what people wrote while she was away, and who is responsible. She also wants to leave a reply.

Because the client's onboarding space is in Valuecase, the Valuecase App, which connects Claude to a Valuecase workspace, has tools named for each question. Its tools for activity and people in a space include `list_space_action_plans` for action plans, `list_space_form_submissions` for submitted forms, `list_space_comments` for existing comments, and `list_space_owners` for owners. Her reply corresponds to `create_space_comment`. Four of the five are listing tools, and `create_space_comment` is the one that adds something. All are shown on the Valuecase App's Claude marketplace listing.